Ravi times his agent's side jobs with a hand-written stopwatch and has no count of the tokens or tool calls they consume. He wants those figures for a weekly team report.

The Python Agent SDK packages them as `TaskUsage`, which holds token and timing data for a background task, meaning work tracked outside the main turn. It is a TypedDict with three integer keys:

```python
class TaskUsage(TypedDict):
    total_tokens: int
    tool_uses: int
    duration_ms: int
```

A TypedDict is read by key, so Ravi writes `usage["duration_ms"]` and not `usage.duration_ms`. He finds the data in the `usage` field of `TaskProgressMessage`, and in the optional `usage` field of `TaskNotificationMessage`. For a subagent, `total_tokens` covers only the latest API request in a progress message and the final API request in a notification.